Priya has spent the morning in Claude Code on a login bug, with detours into lint warnings and a flaky test. She is about to begin a long follow-up task that builds on the login fix, and she worries that a later summary will keep the detours and lose the details she needs.

The `/compact` command accepts instructions for this case. Compaction replaces the conversation with a structured summary, and when Claude Code does it automatically, the pass guesses what is important. With instructions, the summary keeps what Priya chooses:

```
/compact focus on the auth bug fix
```

Timing matters: she should run it before starting the long new task, ahead of the automatic pass, so that the login work is what the summary carries forward.